An overly specific persona can make an AI less helpful, Anthropic cautioned on November 10, 2025. Its comparison sets "You are a world-renowned expert who only speaks in technical jargon and never makes mistakes" against the plainer "You are a helpful assistant", and calls the plainer one often better. The same article, "Best practices for prompt engineering for 2026", finds modern models sophisticated enough that a heavy-handed persona is often not needed. Assigning an expert persona or perspective in a query, for example "You are a financial advisor.", is known as role prompting.